A job that walks through Claude Enterprise members' spend limits should keep running when it meets a level name it was never written for. Raising an error there is the behavior to avoid, and a default branch that passes over the value is the intended handling. The reason is that the Spend Limits API's scope types are an open set, of which `organization`, `rbac_group`, `seat_tier` and `user` are only the known members.